Players of a text adventure can rename their hero at any point, and the game then rewrites the old name throughout the saved conversation before sending it to Claude again. After a move from Claude Haiku 5.5 to Claude Sonnet 5.6, the request that follows a rename fails.

The rewrite is the cause. On Claude Sonnet 5.6, edits to earlier turns return errors by default. The Messages API rule is that when a request sends thinking blocks back, everything before those blocks stays unchanged, and a request that breaks the rule can return a 400 error.

The developer leaves the stored history as it was and announces the new name in the latest user message. This is among the biggest changes for code arriving from Claude Sonnet 5.5, Claude Sonnet 5 or Claude Haiku 5.5.